**Passing directories or files in a new MCP implementation**

A developer writing a new Model Context Protocol (MCP) implementation who needs to pass directories or files has three recommended channels: server configuration, the URIs of resources (a server's data sources), or the parameters of tools (a server's executable functions). These are the alternatives to an MCP client feature that is deprecated as of protocol version `2026-07-28`. That deprecated feature is roots.